**Is my Claude Fable 5.1 agent hanging? Tools keep firing in the logs, but the chat window sat unchanged for minutes. Claude Fable 5 never did this.**

If tool calls are still going out, you're most likely seeing the model's default behavior. During long tool-calling turns, Claude Fable 5.1 writes fewer user-facing updates than Claude Fable 5 does. Two conditions make the gap more pronounced: a higher effort setting and a longer chain of tool calls. Users notice it in one of two forms. The agent goes silent for minutes at a time, or the final message covers only the last step instead of the whole task. Begin by checking whether your client is requesting progress updates at all, since the notes the model does write might not be reaching the screen.